Deletion by the developer is what ends the life of a session transcript in Claude Managed Agents, the beta agent product on Claude Platform. Sessions are stateful resources, so a transcript persists up to the point where the developer deletes it. Sessions that pursued an outcome, meaning a described end result scored against a rubric, follow the same rule. A session that moved to `idle` after its final evaluation still has its transcript stored.